MoSPI's MCP server is the component of the MoSPI listing in the Claude marketplace that connects AI assistants to India's national datasets. According to the listing, those datasets cover GDP, inflation, employment, industrial production, higher education, health, energy, environment, trade, and more. MoSPI stands for the Ministry of Statistics and Programme Implementation, Government of India.